**Moving everyone to a new AWS start URL**

After a merger, Aisha has to point a retail chain's laptops at a new AWS start address. She is drafting instructions that tell staff how to get logged in at the new one, and she wants to know what they will see.

The chain uses Claude Desktop on 3P (third-party) with Amazon Bedrock and in-app AWS sign-in, which is enabled by the four `inferenceBedrockSso*` keys. After a user signs in, the app stores that user's IAM Identity Center token.

Aisha deploys the new value in `inferenceBedrockSsoStartUrl`, keeping all four keys set. The app finds no stored token for the new URL, so it shows the **Sign in with AWS** page on next launch. Her note can simply tell staff to expect that page and to approve the sign-in in the browser.